"Your CA was revoked" is one possible result of checking a Claude Enterprise MCP tunnel, and it is followed when the earlier case, an unknown certificate or token, doesn't apply. Calls fail until the certificate authority (CA) is replaced. If a connect token leaked, have new connect tokens deployed first. Then the Owner asks the engineer who runs the stack to follow the steps titled "If the CA was revoked."